Farah told her contract-review helper agent to quote clause numbers, and the update succeeded. Reports produced through the lead agent still contain no clause numbers, and she has rewritten the instruction three times.

The prompt is not the problem. In Claude Managed Agents (beta header `managed-agents-2026-04-01`), a coordinator lists its child agents in a `multiagent` roster, and that roster pins each child's version at the time the coordinator is created. After a child is updated, existing coordinators keep delegating to the old version. Updating the coordinator re-resolves the roster against the latest child versions, and the change can be to its `multiagent` field or to any other field. In Python:

```python
client.beta.agents.update(
    coordinator.id,
    multiagent={
        "type": "coordinator",
        "agents": [reviewer.id, summarizer.id],
    },
    betas=["managed-agents-2026-04-01"],
)
```

This call omits `version`, so it applies unconditionally. She should include it if concurrent writers are possible.